An engineer at a plant without Autodesk Fusion has modeled four hinge designs by hand and wants a structured comparison of them. She assumes she is locked out because the automated variant generator needs Fusion. Only half of that is true in Anthropic's Claude for Manufacturing plugin. The design-space-explore skill cannot generate variants without Fusion desktop and the document open, but the `trade-study-report` skill is unaffected when Fusion is unavailable. Its input is the variant manifest, the per-variant record of IDs, parameter values, properties, status and document references, and that manifest can be hand-authored by an engineer with no CAD backend at all, per its own contract. She can write the rows for her four hinges herself and give them to `trade-study-report`.